**How a Claude Tag session begins**

A Claude Tag session starts in a fresh sandbox with no repository checked out. The Slack message that tags `@Claude` is the task. If that message names a repository that an admin has granted to the channel, Claude clones it into the sandbox. Only after the clone does the repository's Claude Code configuration take effect, so until then none of it shapes the session.